**Q: A colleague told me Claude Academy's Teaching AI Fluency course has a "Delegation-Description loop" and a "Diligence-Discernment loop." Did I write those down right?**

The four words are correct, but the pairings are mixed up. Teaching AI Fluency covers two loops: the Delegation-Diligence loop and the Description-Discernment loop. Delegation goes with Diligence, and Description goes with Discernment. Alongside those loops, the Claude Academy course covers how to teach the 4Ds. Fix the names in your notes before you reach the end of the course, since the 12-question final quiz revisits both loops, together with teaching the 4Ds and the course's strategies for assessment and assignments.